**Claude won't split off a task, even when asked directly**

Tomás, a backend developer at an online retailer, asks Claude to hand a database migration to a separate session while he keeps working on the API. Claude can't do it. He rephrases the request twice and gets the same result.

His wording isn't the problem. He is using Code in Claude Desktop on third-party (3P), and his administrator has blocked nested sessions, which are separate sessions that Claude starts for a task. The block consists of two names in the `disabledBuiltinTools` configuration key: `mcp__ccd_session__start_session` and `mcp__ccd_session__hand_off_to_session`.

With both names listed, Claude can't start a nested session at all. An explicit request from the user makes no difference, and Claude can't start one from inside another nested session either. Tomás should raise the matter with the administrator who deploys the configuration.